The help center of an online shop is about to publish a summary that lists both a 30-day and a 45-day return deadline. The shop's app asked Claude to summarize the new returns policy, then pasted the old and new policies back to back with nothing marking either one.

Nothing in that prompt says which policy is new, so Claude can't tell and might summarize both to be safe. Customers would then read two different deadlines for returning an item. The fix on Claude Platform is to label each policy with XML tags, which are names in angle brackets placed around a part of the prompt:

```text
<old_policy>
Returns are accepted within 30 days.
</old_policy>

<new_policy>
Returns are accepted within 45 days.
</new_policy>
```

The `<old_policy>` and `<new_policy>` tags identify the current version, so Claude can summarize the right one.